# Troubleshooting: Claude Code updates, but the old version keeps starting (macOS and Linux)

**Symptom.** On a native installation of Claude Code, `claude update` printed a line ending with `to version <new version>`, which means an update installed. The next session still runs the earlier version.

**Possible cause.** The launcher may have been replaced. The launcher is the file at `~/.local/bin/claude`, which the native installer on macOS and Linux manages as a symlink into `~/.local/share/claude/versions/`. A script of your own in that spot survives both auto-update and `claude update`. New releases still land under `versions/`, but what runs is whatever version your script starts.

**Confirm it.** Run `claude doctor`. With a custom launcher, it reports that the launcher `was not created by the native installer`. A second sign is that every installed version is still on disk. Claude Code retains them all because it can't tell which one your launcher needs.

**Fix.** Replace the script with a symlink to an installed version.

1. Copy `~/.local/bin/claude` to another folder if you want to keep the script, because step 3 overwrites it.
2. See which versions are available:

   ```bash
   ls ~/.local/share/claude/versions/
   ```

3. Link one of them, substituting a listed version number for `VERSION`:

   ```bash
   ln -sfn ~/.local/share/claude/versions/VERSION ~/.local/bin/claude
   ```

4. Run `claude doctor` again and check that the launcher warning has disappeared.

**Afterwards.** To update without waiting for the next background check, run `claude update`. When you already have the newest version, it answers `Claude Code is up to date (<version>)`. The shorter message `Claude is up to date!` comes from installs managed by Homebrew, WinGet or apk.